**Q: I've had contract tools hand me lists of "consider revising this clause." What comes out of the vendor-agreement-review skill in Anthropic's commercial-legal plugin?**

A review memo meant for a lawyer to act on in one pass. The skill, from the anthropics/claude-for-legal repository, requires four things for every issue raised: a severity, an explanation of the business impact, a proposed fix, and an escalation call where one is needed. It addresses your complaint by name, telling Claude to say what to do about each deviating term "with specific redline language, not vague 'consider revising.'" Redline language here means the actual wording proposed for the contract. The memo remains a draft that a lawyer reviews and verifies before deciding.